**Q: How do I launch the ElevenLabs + Claude voice assistant, and how does it know when I'm done talking?**

You tell it by pressing Enter. The WebSocket voice assistant in the ElevenLabs <> Claude cookbook, in Anthropic's claude-cookbooks repository, starts with this command:

```bash
python stream_voice_assistant_websocket.py
```

A turn then goes as follows:

1. Press Enter to start recording.
2. Speak your question into the microphone.
3. Press Enter again to stop recording.
4. The assistant responds with natural speech.
5. Repeat for another question, or press Ctrl+C to exit.